**Troubleshooting: new spans appear after upgrading google-cloud-sdk (Anthropic TypeScript SDK)**

**Symptom.** You upgraded the google-cloud-sdk package from Anthropic's TypeScript SDK repository, and your exported traces now contain spans that your own code did not create. A span is OpenTelemetry's record of a single operation in a trace.

**Cause.** Release 0.1.0 (2026-10-14) gave the client native support for OpenTelemetry tracing. The behavior has a condition: your app registers a global tracer provider, the object through which OpenTelemetry spans get created. When that is so, the SDK uses the provider to create its own spans after the upgrade, and they are exported together with your other traces unless you disable tracing.

**Check.** Look in your startup code for the registration of a global tracer provider. If you find one and you have not turned the SDK's tracing off, the additional spans are expected behavior and not a fault.

**If you want the spans.** Leave the configuration alone. They are already exported with the rest of your traces.

**If you do not want them.** There are two ways to switch the tracing off, and either one is enough.

The first is in code. Pass this option to the client:

```ts
{ openTelemetry: false }
```

The second is the environment variable, which avoids editing the place where the client is constructed:

```sh
export ANTHROPIC_OPEN_TELEMETRY=false
```

Copy the names exactly. The client option is camel-cased as `openTelemetry`, while the variable is spelled `ANTHROPIC_OPEN_TELEMETRY`, with an underscore between `OPEN` and `TELEMETRY`.